`images`, `links`, `client` and `client_url` are top-level fields that a PagerDuty Events API v2 `/v2/enqueue` body can carry besides `routing_key`, `event_action`, `dedup_key` and `payload`. Each `images` entry has `src`, `href` and `alt`, while each `links` entry has `href` and `text`. The `pagerduty-api` skill in Anthropic's claude-tag-plugins repository illustrates them with a runbook link:

```json
"images": [{"src": "https://...", "href": "https://...", "alt": "..."}],
"links": [{"href": "https://...", "text": "Runbook"}],
"client": "My Monitoring System",
"client_url": "https://..."
```